A lab manager runs a data-sorting prompt at 2:00 AM. Most mornings he finds that it waited at an approval prompt nobody was awake to answer, and after two hours the app declined the step and went on without it.

For a scheduled task in the Claude tab of Claude Desktop on third-party (3P), the option **Skip all approvals** addresses this. It requires Claude Desktop 20.3155.0 or later, and the administrator must set the configuration key `skipApprovalsEnabled` to `true`. The lab manager then creates or edits the task and chooses **Skip all approvals** under **Permissions**.

Both of them should weigh the effect first: scheduled runs then act without most approvals, including when nobody is at the device. The option removes most approvals, not every one. The device must still be awake with the app open for the run to happen.